**The side-effect gate for effort sweeps**

The side-effect gate is a check applied before a Claude API effort sweep, in which sample requests are replayed at several effort settings. It asks whether a replay would execute tools that mutate real state. If so, point the replay at a scratch environment or stub those tools first. When neither option is possible, sweep only the requests that are safe to replay and say so in the report. A sweep is never worth a production mutation.